**Q: "Deflection rate" for a Claude support chatbot: definition and a realistic target?**

Deflection rate is the percentage of customer inquiries that the chatbot handles successfully without human intervention. The word "successfully" is part of the definition, so the figure counts inquiries that the chatbot actually dealt with, not merely those that never reached an agent.

A typical target is 70–80 percent, and where you aim depends on how complex your inquiries are. It belongs to the metrics for the business impact of using Claude for support, along with sentiment maintenance, customer satisfaction score and average handle time. Read it next to escalation efficiency, which checks that queries needing a human do get escalated and targets 95 percent or higher accuracy.